**Q: What syntax do Claude Tag's channel name patterns use, and how many can I add?**

Write the pattern in lowercase, like a Slack channel name, and use two wildcards. `*` matches any run of characters, and `?` matches exactly one character. For example:

```
inc-*
*-confidential-*
```

The first pattern matches every channel whose name starts with `inc-`. The second matches any name that contains `-confidential-`.

This syntax works in both of Claude Tag's channel name rules, the **Blocked channel patterns** list and the **Auto-join channels** table. Each of the two holds up to 50 patterns, and a pattern can be up to 80 characters long.